An IT lead named Farah, an Owner on the Enterprise plan, wants one engineer to run the company's GitHub pull request agents without becoming an Owner. The Claude Ship Admin permission does this for Code Review, PR Steward, and Claude Approvals, and granting it takes three steps:

1. In **Organization settings > Roles**, add a role. Under **Admin permissions**, set **Claude Ship Admin** to **Can manage**. Under **Capabilities**, leave on only the features the engineer uses in their own work, then save.
2. In **Groups**, add a group with that role and the engineer.
3. In **Members**, or in the identity provider if it manages roles, set the engineer's role to **Custom**.

The last step has a consequence: the member loses their built-in role, such as User or Admin. The permission doesn't cover adding usage credits or changing organization spend limits.